**Q: Quick check before I ship: the MCPB manifest confines my server to the folder the user picked, so I don't need my own path checks, right?**

A: That's mistaken. MCPB, the format that bundles a local MCP server with its runtime, has no manifest-level sandbox, and the server process runs with full user privileges. The build-mcpb skill in Anthropic's mcp-server-dev plugin puts it plainly: "Sandboxing is entirely your job."

It asks for three things in your own code: validate paths, refuse to escape the configured root directory (`ROOT` in its example server), and allowlist the processes you spawn. For details, it points to its `references/local-security.md` file.